**I installed the litigation-legal plugin, so /oc-status will now run itself every week, correct?**

No. The `/oc-status` skill in Anthropic's claude-for-legal repository is designed for weekly use, but automated scheduling depends on a scheduled-tasks integration that does not come bundled with the plugin. Without it, nothing triggers the run for you. The skill's suggestion is to set a recurring reminder, for example Monday morning on your calendar, and invoke it yourself:

```
/litigation-legal:oc-status
```

Each run then drafts the status-request emails to outside counsel for that week.